**`Anthropic::Streaming::TextEvent` (Anthropic Ruby SDK)**

`Anthropic::Streaming::TextEvent` is yielded by a `MessageStream` in the Anthropic Ruby SDK whenever the API returns a text `content_block_delta` event. It carries two values. `event.text` is the delta, meaning the newly arrived piece, and `event.snapshot` is the text accumulated so far.

```ruby
stream.each do |event|
  case event
  when Anthropic::Streaming::TextEvent
    event.text  # " there"
    event.snapshot  # "Hello, there"
  end
end
```